Workload Identity Federation (WIF) is the way to mint an `org:admin` access token for the Claude Platform Admin API when the workload is non-interactive, as in CI. It takes the place of the interactive sign-in that an administrator performs with the `ant` CLI's `ant auth login` command. The token then authenticates Admin API calls in the `authorization: Bearer` header.